`ThinkingConfigParam?` is the type of the `Thinking` property on `MessageCreateParams` in the Anthropic C# SDK for the Claude API. It converts implicitly from the concrete variant classes, of which `ThinkingConfigAdaptive` is one. A variant instance can therefore be assigned straight to the property, with no wrapper object around it.

```csharp
var parameters = new MessageCreateParams
{
    Model = "claude-opus-5-6",
    MaxTokens = 16000,
    Thinking = new ThinkingConfigAdaptive { Display = Display.Summarized },
    Messages = [new UserMessageParam { Content = "Solve: 27 * 453" }],
};
```